**Thread gone, 404 on continue. Does the Claude SDK thread helper recover or do I write the retry?**

It recovers. With message threads (beta on the Claude API), a continue request sends only the new messages and points at the previous response `id`. The SDK thread helper reacts to three error codes on such a request:

- `thread_not_found`
- `thread_already_continued`
- `thread_continue_in_flight`

For any of them, the helper performs a replay: it sends the whole conversation again, one time, as a new create request. The 404 you describe is `thread_not_found`, which the API returns when it can no longer continue the thread. Two other thread errors, `thread_fingerprint_mismatch` and `thread_unsupported_request`, are not on the replay list and reach your code.